A construction firm's admin console shows a Claude on/off light for each job-site Slack channel. Many channels show "off" although crews are talking to Claude in them, because the code treats a `null` setting as disabled.

The cause lies in how Get Slack Channel works in the Claude Tag API, a beta limited to Claude Enterprise organizations. The request takes the `slch_` ID that a list lookup returns. Unless `include_inherited` is sent, it returns stored values, and any setting that the channel inherits appears as `null` in the JSON. The parameter is `includeInherited` in the Java and PHP SDKs and `IncludeInherited` in C# and Go.

A `null` from a plain read can therefore stand for an inherited setting and doesn't prove that Claude is off. The light should be driven by reading what applies in the channel, inherited settings included.